**Finding an Anthropic Terraform resource that the Claude docs don't mention**

A resource type missing from the Claude Platform docs can still exist in the Anthropic Terraform provider, since those docs cover only part of the provider's types. The full list, along with every resource's arguments and attributes, is on the Terraform Registry under `registry.terraform.io/providers/anthropics/anthropic`. Keep teardown in mind when adopting one: for some resources, `terraform destroy` halts with an error because deletion protection starts out enabled.